**How to set up the workspace-based beta clients in the Anthropic PHP SDK**

These steps cover the two beta clients in the Anthropic PHP SDK that take a workspace ID: `Anthropic\Aws\Client` for Claude Platform on AWS, and `Anthropic\GoogleCloud\Client` for Claude Models on Google Cloud (Anthropic managed).

**1. Install the SDK.** Its Packagist name is `anthropic-ai/sdk`, and it needs PHP 8.1.0 or higher. Guzzle is the recommended HTTP client.

```bash
composer require "anthropic-ai/sdk" "guzzlehttp/guzzle:^7"
```

**2. Add the package that your client requires.** Each of the two clients has a soft dependency, a package that this particular client needs. For `Anthropic\Aws\Client` it is `aws/aws-sdk-php`. For `Anthropic\GoogleCloud\Client` it is `google/auth`.

**3. Provide the workspace.** One option is the `workspaceId:` named parameter:

```php
// Claude Platform on AWS (beta)
$aws = new Anthropic\Aws\Client(workspaceId: $awsWorkspaceId);

// Claude Models on Google Cloud, Anthropic managed (beta)
$gcp = new Anthropic\GoogleCloud\Client(workspaceId: $gcpWorkspaceId);
```

The other option is an environment variable, and each client has its own:

| Client | Environment variable |
|---|---|
| `Anthropic\Aws\Client` | `ANTHROPIC_AWS_WORKSPACE_ID` |
| `Anthropic\GoogleCloud\Client` | `ANTHROPIC_GOOGLE_CLOUD_WORKSPACE_ID` |

**4. Know where the code lives.** To read the SDK's implementation, go to the GitHub repository `anthropics/anthropic-sdk-php`. The repository name differs from the Packagist name, and `composer require` takes the Packagist one.